**Why a project's settings cannot turn on telemetry export in Claude Code**

Enabling OpenTelemetry export, choosing its endpoint, or capturing content through project or local settings stopped working on September 24, 2026, when Claude Code 2.1.282 began ignoring such variables there. To see which telemetry variables in a project's settings files were ignored, or which ones turned telemetry off, check the notice at startup, `/status` or `claude doctor`, all three of which gained that list in the release. Affected variables included `CLAUDE_CODE_ENABLE_TELEMETRY` and `OTEL_LOG_*`.